**Why Claude can't fetch `http://localhost:3000` with its web tool**

A URL such as `http://localhost:3000`, or a single-word intranet address such as `http://wiki/`, has a hostname with no dot in it. When Claude passes one of these to the fetch tool in Claude Code, no request is sent at all. The tool is WebFetch, and it rejects the URL up front with `WebFetch cannot fetch localhost or other hostnames without a dot. To reach a local server, use Bash with curl instead.`